**Q: Our repo has always synced to claude.ai/design. How do I keep pushing component updates there from Claude Code?**

That destination is gone: standalone Claude Design at claude.ai/design has closed. You now sync to the artifact, a page on claude.ai, that your design system moved to.

1. Open **Design systems** settings at claude.ai/settings/design-systems, select the design system, and copy the artifact's link.
2. If someone else owns the artifact, ask them to make you an editor.
3. Run `/design-sync` in Claude Code.
4. When Claude asks where to sync, reply with the link.

This sync's changes to the artifact can't be undone. When Claude lists the files to replace or remove, decline and make a backup with **Duplicate** first if you might need the current versions.